An on-call engineer, Yuki, is paged because a Zoom transcription bot dropped out of a meeting and logged only the number 24. She needs to know whether the cause was the network, the credentials or something else.

The number belongs to `RTMS_STOP_REASON`, the enum in which Zoom RTMS, the protocol that sends meeting media to a client, records why a stream stopped. The RTMS data types reference in the Zoom plugin for Claude (anthropics/knowledge-work-plugins) defines 24 as `STOP_BC_KEEP_ALIVE_TIMEOUT`: three keep-alive requests were missed. Those are the server's heartbeat pings, `KEEP_ALIVE_REQ`, which the client answers with `KEEP_ALIVE_RESP`, so Yuki checks that reply first.

Other error and connection reasons include:

```
10     STOP_BC_INTERNAL_EXCEPTION
11     STOP_BC_CONNECTION_TIMEOUT
12-14  instance, signal, data connection interrupted
15-16  signal, data connection closed abnormally
17     STOP_BC_EXIT_SIGNAL
18     STOP_BC_AUTHENTICATION_FAILURE
19     STOP_BC_AWAIT_RECONNECTION_TIMEOUT
```

A failed authentication would have appeared as 18.